One correction can carry across several agents in the Nakama, the fleet run by Anthropic sales rep Shahboz Ibragimov. He said in October 2026 that a phrasing fixed once in drafts from his reply agent, Henji, stops recurring in the work of the agents Sabaki and Nokori. Differences between what an agent drafted and what he sent are saved as notes on his phrasing, along with anything new turned up in internal docs and official websites. All of it goes into a single Claude Managed Agents memory store that every agent reads and writes.